**Validating a marketplace that is still a skeleton**

A Claude Code marketplace file with a name and an owner, but no entries and no explanatory text, looks like this:

```json
{
  "name": "my-marketplace",
  "owner": { "name": "Platform Team" },
  "plugins": []
}
```

Neither gap counts as an Error. `claude plugin validate` gives one Warning that the marketplace has no plugins defined and another suggesting that a description be added so users understand the offering. The `marketplace.json` fields behind these Warnings are `plugins` and `description`.